The `/chronology` skill in the litigation-legal plugin (Anthropic's anthropics/claude-for-legal repository) tells Claude to load two files first. The matter's `matter.md` supplies the theory, the pivot fact and the key facts. The plugin's `CLAUDE.md` supplies the document storage sources and the default matter folder pattern. The finished timeline is written to `chronology.md` in the same matter folder, or to a format variant when a flag asks for one. The paths, where `[slug]` identifies the matter, are:

```
~/.claude/plugins/config/claude-for-legal/litigation-legal/matters/[slug]/matter.md
~/.claude/plugins/config/claude-for-legal/litigation-legal/CLAUDE.md
~/.claude/plugins/config/claude-for-legal/litigation-legal/matters/[slug]/chronology.md
```